**Glossary: terms in a `hillclimb` report**

`hillclimb` is a command of the Claude API skill that tests changes to effort, model and prompts against an evaluation set, looking for a cheaper or better configuration. The examples come from two searches Anthropic ran on September 6, 2026, on the 114 retail tasks of the tau2-bench benchmark, using earlier models: the first started from Claude Opus 5 and the second from Claude Sonnet 5.

**Plan.** The proposal that follows the command's four questions. No money is spent until you approve it.

**Round.** One proposed change, run on the full set. An improved number is only half the test for keeping the change.

**Mechanism.** The predicted reason a change should work. It has to be visible in the usage data, or the change is dropped.

**Held-out tasks.** Tasks the search never reads. Anthropic divided the 114 tasks evenly, 57 for searching and 57 held out.

**Floor.** The pass rate that each change is judged against. The first search went 2 points below its 76.0% start, to 74.0%, and rounded up to 43 of 57 tasks. The second search used 45 of 57, or 78.9%.

**Cost gate.** The saving a change must reach. It was 15% in the second search.

**Adoption gate.** The gain a change must promise. One prompt edit in the first search predicted 0.5 more tasks against a 2-task gate, so it was never run.

**Stop.** The point where three rounds in a row have brought nothing.

**Confirm.** The re-test of the winner on fresh runs. Scores in these reports rest on different amounts of evidence: starting points and the confirmed configuration averaged three held-out runs, kept steps were decided on two, and the remaining candidates had one or two.